**Data retention errors after switching to Claude Opus 5.6**

*Opus 5.5 never cared about our retention setup, so I assume 5.6 doesn't either. Right?*

That assumption no longer holds. Claude Opus 5.6 requires 30-day data retention unless your organization is eligible to use it with zero data retention (ZDR). Claude Opus 5.5 has no such requirement.

The failure looks different by platform. On the Claude API, a request that doesn't meet the requirement returns a 400 error. On Claude Models on Google Cloud (Google managed), it returns a 403 error, and it keeps doing so until you turn on data sharing.

If you use Legacy ZDR or reach Claude through a cloud platform, check whether you need to turn on retention before you switch models.